What should a charity's volunteer-coordination app save after it sets up a new team in Claude Enterprise, and why does the permissions column come back blank? The answer is in the response to `POST /v1/organizations/rbac_groups`, the Admin API call that creates a group (available to Claude Enterprise organizations, with the `write:rbac_groups` scope):

```json
{
  "type": "rbac_group",
  "id": "rbac_group_01UvWxYzAbCdEfGhIjKlMn",
  "name": "Engineering",
  "source_type": "direct",
  "role_ids": [],
  "created_at": "2026-07-09T18:00:00Z",
  "updated_at": "2026-07-09T18:00:00Z"
}
```

The app should keep `id`, which begins with `rbac_group_` and is what later calls use to address the group. `role_ids` is an empty list because a group is created without roles, so the blank column is correct. `source_type` reads `direct`, marking a group the enterprise made itself, as opposed to a `scim` group provisioned by an identity provider. `type` is `rbac_group`, and `created_at` and `updated_at` are timestamps.